**A weather answer in one awaited call**

Mei is prototyping a trip planner. She wants Claude to call her weather function and hand back a finished answer, and she already describes her data with Zod.

In the Anthropic TypeScript SDK, the beta helper `betaZodTool` turns a name, a Zod `inputSchema`, a description and a `run` function into a runnable tool. It is imported from `@anthropic-ai/sdk/helpers/beta/zod`, and `z` comes from `zod/v4`. The tool runner invokes the tool automatically, and awaiting it returns the final message.

```ts
import Anthropic from '@anthropic-ai/sdk';
import { betaZodTool } from '@anthropic-ai/sdk/helpers/beta/zod';
import { z } from 'zod/v4';

const anthropic = new Anthropic();

const weatherTool = betaZodTool({
  name: 'get_weather',
  inputSchema: z.object({
    location: z.string(),
  }),
  description: 'Get the current weather in a given location',
  run: (input) => {
    return `The weather in ${input.location} is foggy and 60°F`;
  },
});

const finalMessage = await anthropic.beta.messages.toolRunner({
  model: 'claude-sonnet-5-6',
  max_tokens: 1000,
  messages: [{ role: 'user', content: 'What is the weather in San Francisco?' }],
  tools: [weatherTool],
});

console.log(finalMessage.content);
```

Mei replaces the fixed string in `run` with her real lookup.